**Only 20 connectors came back from List Connectors, but we have more. How do I get the rest?**

Twenty is the default page size of `GET /v1/organizations/connectors` in the beta Claude Connectors API (Claude Enterprise only). Set `limit` to any value from 1 to 100 to change it.

Each response holds a `data` array of connector objects and a `next_page` value, which is either a token or null. To fetch the following page, send that token back as the `page` parameter. It is an opaque cursor, so pass it unchanged; `page` does not take a page number.

```bash
curl -G https://api.anthropic.com/v1/organizations/connectors \
    --data-urlencode 'limit=100' \
    --data-urlencode "page=$NEXT_PAGE" \
    -H 'anthropic-version: 2026-10-21' \
    -H 'anthropic-beta: ce-connectors-2026-09-16' \
    -H "Authorization: Bearer $ANTHROPIC_API_KEY"
```